**How to archive one thread of a Managed Agents session on Amazon Bedrock**

A session in Claude Managed Agents on Amazon Bedrock can hold several execution threads. A developer who wants to archive one of them sends a POST request that identifies both the session and the thread in the URL:

```
POST /anthropic/v1/sessions/{session_id}/threads/{thread_id}/archive
```

This operation is called Archive Session Thread. It belongs to the beta part of the Claude API, and the `/anthropic/v1/` path shown here is the one used on Amazon Bedrock.